**What values does `PluginReach` take in the Claude API, and can a plugin's share target be a single person?**

`PluginReach` is a string with three possible values: `"contained"`, `"privileged"` or `"remote"`. And yes, a share target can be one member. In the organization Plugins resource, `PluginShareTarget` is a union of three types: `PluginTargetOrganization`, `PluginTargetRBACGroup` (an RBAC, or role-based access control, Group) and `PluginTargetOrganizationMember`.

```
PluginReach = "contained" or "privileged" or "remote"
PluginShareTarget = PluginTargetOrganization or PluginTargetRBACGroup or PluginTargetOrganizationMember
```

That member variant is what separates it from `PluginInstallationTarget`, which allows only `PluginTargetOrganization` or `PluginTargetRBACGroup`.